**Glossary: terms around Claude structured outputs**

**Structured outputs.** The Claude Platform feature that makes Claude's response conform to a JSON schema included in the request. Pick it when Claude's answer has to take the format of an API response, meaning JSON with a fixed set of fields.

**JSON schema.** The description of the shape that the answer must take. In the Anthropic Python SDK it can be written as a Pydantic model and passed as `output_format` to `client.messages.parse`. It is also the only part of a structured outputs request that is cached.

**User message.** The part of the request that states the content. A message such as "Write an API response: request req_2abc3def has an invalid email." tells Claude what happened, and the JSON format is left to the schema.

**Zero Data Retention (ZDR) eligibility.** For structured outputs the eligibility is "qualified". Prompts and Claude's outputs are not stored. The JSON schema is cached for up to 24 hours, counted from its last use.

**Covered Models.** A group of models for which restrictions apply to the ZDR terms above.

**Strict tool use.** The mode turned on by setting `strict: true` on a tool. The qualified ZDR terms extend to it: the schema alone is cached for up to 24 hours since last use, prompts and outputs are not stored, and the Covered Models restrictions hold.

**Grammar pipeline.** The mechanism that structured outputs and strict tool use have in common. That shared pipeline is the reason one set of retention terms describes both.